**Q: We use Linear on my team, so I'm curious about that part of Deal Desk. What does it do, and how do I switch it on?**

It is an optional feature of Anthropic's Deal Desk workshop on Claude Managed Agents. The coordinator agent can read open diligence issues from Linear over MCP, and the end user's Linear token is held in a Vault. Enabling it takes five steps:

1. Fill in `LINEAR_API_KEY` and `LINEAR_TEAM_ID` in `.env`.
2. Run `./bin/seed-linear.sh`, which creates some fictional diligence issues.
3. Create a Vault holding the same Linear token.
4. Set `VAULT_ID`.
5. Toggle "MCP" on in the New Session modal.